Validated JSON from a Claude Agent SDK agent can lack any field that the schema leaves out of `required`, because the agent drops optional values it could not find. A TODO item may arrive without an `author` when git blame information is unavailable for its file. Consuming code therefore confirms that the field exists before using it. TypeScript does this with `if (todo.author)`, and the Python TODO tracking example uses the membership test `if "author" in todo:` on data taken from the result message:

```python
data = message.structured_output
for todo in data["todos"]:
    print(f"{todo['file']}:{todo['line']} - {todo['text']}")
    if "author" in todo:
        print(f"  Added by {todo['author']} on {todo['date']}")
```